A media-monitoring company tests self-hosted Claude Managed Agents with Docker Compose on an Arm machine and runs production on Kubernetes. An engineer wants to send a trial email from each environment and needs the right binary path for both.

The `check-mail` subcommand sends a test email and reports whether the SMTP server accepted it. On Docker Compose:

```bash
docker compose exec cma-server /opt/cma-server/bin/linux_amd64/cma-server check-mail \
  -config /etc/cma-server/config.yaml -to user@example.com
```

Because her test host is Arm, she replaces `linux_amd64` with `linux_arm64`. On Kubernetes, the binary lives at `/usr/local/bin/cma-server`:

```bash
kubectl -n cma-server exec deployment/cma-server -- /usr/local/bin/cma-server check-mail \
  -config /etc/cma-server/config.yaml -to user@example.com
```

The flags are the same in both environments. She swaps in each recipient's address for `user@example.com`.